**Running and queued commands during a pause**

Commands don't always stop when you pause an agent on a self-hosted Claude Managed Agents server. The release's sandbox images usually end running commands at once, or within about 30 seconds if the worker still responds. Other workers can finish them. While the agent is `pausing`, any worker can start a queued command or file write, even one that the session history shows as interrupted. Stop the sandbox, and check whether the last tool calls took effect.